**Quick one: I want Claude Code to permit only the filesystem MCP server that I launch with `npx`. Config?**

Add a `serverCommand` entry to the `allowedMcpServers` allowlist in `settings.json`:

```json
{
  "allowedMcpServers": [
    { "serverCommand": ["npx", "-y", "@modelcontextprotocol/server-filesystem"] }
  ]
}
```

This allows only the stdio server started by that command. Claude Code matches the array exactly, command and arguments alike, so a launch line with different arguments won't match. Other servers users add are blocked, including plugin servers and ones passed with `--mcp-config`, although some servers, such as `managedMcpServers` entries, skip the allowlist. Entries in other settings files merge with this one unless `allowManagedMcpServersOnly` is set in managed settings.